After each browser step, a bike-share operator's station-status agent appends a separate message to the conversation. With three steps in one turn, the developer is unsure how to package the replies and what a plain click should say.

For the browser use tool (`browser_toolset_20260801`), a batch of member calls is answered in the next `user` message, all together. Each `tool_use` block gets one `tool_result`, matched by `tool_use_id` and carrying `toolset_name`. For a successful action, brief text is enough:

```json
{
  "type": "tool_result",
  "tool_use_id": "toolu_01D7FLrfh4GYq7yT1ULFeyMV",
  "toolset_name": "browser",
  "content": "Clicked element ref_3."
}
```

An unanswered call makes the API reject the next request. These rules carry over from the computer use tool's batch contract. Browser use departs from it on two points only: the halt text for skipped calls, and what a successful result's `content` holds.